A chief financial officer approves a recalculation in TRES Finance and wonders whether he must keep asking if it is finished, then separately request the numbers.

Neither is necessary under the tres-cost-basis skill in the TRES Finance plugin for Claude Code. After triggering a cost basis calculation, the skill tells Claude to poll the status, meaning to check it repeatedly, about every 10 seconds until `status` is `DONE`. The status comes from this query:

```graphql
query CostBasisGetStatus {
  costBasisGetStatus {
    status
    firstStartedAt
    lastFinishedAt
    updatedAt
  }
}
```

Once the calculation is done, Claude is to proceed automatically to two things: the cost basis results per asset and the financial issues, such as a negative balance or missing fiat value. The skill's stated aim is that the user always has fresh results and understands the calculation state before viewing data.